Nobody at the bakery cooperative remembers starting anything at four in the morning, yet Ines, its operations coordinator, finds that their agent deployment ran then. She asks the developer whether someone was logged in or whether it went off by itself.

The developer looks at what triggered the run. For Managed Agents deployment runs in the Claude API beta, that is expressed by `BetaManagedAgentsTriggerType`, and for this run the value is:

```
"schedule"
```

This value means that the run was fired by the deployment's cron schedule, the time-based rule that determines when it recurs. Had somebody started it by hand, by creating a session directly against the deployment, the value would have been `"manual"`, the only other option. Ines has her explanation: the cron schedule fired the run.